**`results_url` on a Message Batch**

The `results_url` property of a Message Batch is where the batch's results are available for download in the Claude Message Batches API. The Console provides the results too, provided your organization's permissions allow it. Results can be large, so the recommended approach is to stream them back instead of downloading the whole set at once.